**Emails unchanged in Claude after editing an Okta SCIM mapping**

Existing records keep their old email after a SCIM attribute mapping is edited in Okta, even when an incremental sync runs. A Claude Enterprise plan or Console organization fixing an SSO/SCIM email mismatch needs a full re-sync, and people should wait to log in again until provisioning logs show the new values and Reports → System Log has been checked for errors. To refresh only selected people, go to Provisioning → Push Users and click Push Now. To refresh everyone assigned, open Provisioning → To App and click "Force Sync."